**Finding out that a feed has been shut off**

Kwame is writing a client library for three kinds of apps: some keep a connection open, some check in periodically, and some receive callbacks. Each must notice when the server has stopped its feed for good.

The MCP Events extension (Model Context Protocol SEP-3415, created 2026-10-05, status Final) calls this subscription termination. It happens when the principal's access is revoked or the event type is removed or changed incompatibly, and each delivery mode has its own transport for the signal:

| Mode | How termination arrives |
| - | - |
| Push (long-lived `events/stream` request) | `notifications/events/terminated` on the stream |
| Poll (request/response) | A JSON-RPC error response to the next `events/poll` request |
| Webhook (registered callback URL) | A signed `{"type":"terminated",...}` envelope POSTed to the callback URL |

Kwame needs three listeners, but the nested `error` object has the same shape in all of them.